**Q: What does the failure look like if I make the Claude API reject mismatched thinking blocks instead of dropping them?**

Send the `thinking-binding-controls-2026-08-01` beta header and set the behavior:

```json
"thinking": {"type": "adaptive", "block_binding": {"prefix_mismatch_behavior": "error"}}
```

On a preserved-thinking model such as Claude Fable 5.2, a prefix mismatch (the history before a replayed `thinking` block has changed) then returns a 400 such as:

```text
messages.7.content.0: Invalid `signature` in `thinking` block. The block is bound to a different conversation. Remove the block, or set `thinking.block_binding.prefix_mismatch_behavior` to "drop_block".
```

The leading path identifies the failing block. The message offers two ways forward: remove that block, or switch the setting to `"drop_block"`.